Hannah coordinates a clinical trial and has just received a proposed site investigator's name and state, with nothing else. Before contracting, she wants to see whether this person appears as a US healthcare provider with a fitting specialty.

Claude's NPI Registry connector can check a provider's credentials, specialty and practice location before onboarding, contracting or referral, and it can check US clinical trial investigators by name and state. Without a National Provider Identifier (NPI), Hannah could write, "I have a clinical trial investigator named Dr. Sarah Johnson in Minnesota. Can you find her NPI and verify her credentials?" With a number in hand, the prompt is shorter: "Validate NPI 1043248818 and show me their credentials and specialty." The license number and state on the record are what the provider reported, so Hannah still confirms with the state licensing board that the license is active.